**Comparison: the bottom and the top of the AI maturity curve**

Anthropic's guide "The AI Investment Firm" orders a firm's use of Claude into four levels: individual tasks, team workflows, department KPIs and core business processes. The model exists to show where a firm is today and what reaching the next level takes. Its two ends differ sharply.

| | Individual tasks (first level) | Core business processes (top level) |
|---|---|---|
| Unit of work | A single task | A process, run end to end |
| Claude's part | Responds to prompts, with connectors to people's own tools | Runs the process |
| The person's part | Prompts Claude | Checks the exceptions and a sample of the rest, and approves results before they are acted on |
| What comes next | Senior people write the team's methods down as skills | This is the end state |

The guide observes that most firms begin by giving employees a chat assistant for drafting emails or doing research. Those that rise connect Claude to their teams' systems and trust it with more complex work, while employees build fluency from single tasks to running several workflows in parallel.

Between the two ends, work passes to Claude in stages. Each process moves on once evals, meaning evaluations of the agent's work, indicate that it has met the standard its owner set.